A developer building a travel-planning chat app wants Claude to look up the weather for Paris and London during a conversation, while the reply appears word by word. Her prototype runs each lookup by hand, sends the result back, and shows nothing until the end.

The tool runner in the Claude TypeScript SDK covers both needs. It is a beta helper that executes the tools Claude calls and continues the conversation, and setting `stream: true` makes its turns stream. The client is created with `new Anthropic()` from `@anthropic-ai/sdk`.

```typescript
import Anthropic from "@anthropic-ai/sdk";

const client = new Anthropic();

let runner = client.beta.messages.toolRunner({
  model: "claude-opus-5-6",
  max_tokens: 64000,
  tools: [getWeather],
  messages: [
    { role: "user", content: "What's the weather in Paris and London?" },
  ],
  stream: true,
});
```

Here `getWeather` is a tool defined beforehand, for example with `betaZodTool`. The method lives under `client.beta.messages`.